A backend developer at a delivery startup learns that checkout failed for some shoppers overnight. She has a vague complaint and no picture of what the code was doing when it broke, and she wants a tool that captures that picture.

Sentry is built for this job. It is a software monitoring platform that ingests billions of events daily and gives development teams the context they need to debug production issues. For every error, Sentry provides stack traces, profiling data, trace connections, logs, spans and metrics, so she can reason from recorded evidence instead of from the complaint alone.

Anthropic's case study on Sentry lists it as a medium-sized company in the software industry, located in North America, and describes how Sentry built end-to-end bug fixing with Claude Managed Agents.